`text_stream` and `get_final_message()` both belong to the stream that `messages.stream()` returns in the Anthropic Python SDK for the Claude API. The first yields Claude's text in pieces, and the second gives the accumulated message. They are available because this helper accumulates state. The low-level `messages.create(stream=True)` call provides only a raw event iterator.

```python
with client.messages.stream(
    model="claude-opus-5-6",
    max_tokens=64000,
    messages=[{"role": "user", "content": "Summarize the rules of chess"}]
) as stream:
    for text in stream.text_stream:
        print(text, end="", flush=True)
    final = stream.get_final_message()
```